Sofia is turning Claude Desktop change records into readable sentences for a weekly IT newsletter and needs to know which address each record concerns.

Her input is the `claude_desktop_deployment_configuration_updated` activity from the Compliance API (`GET /v1/compliance/activities`), logged when an administrator creates or replaces the deployment configuration. Each entry in its `endpoint_changes` array names the endpoint in `setting`, written as a path:

- `inference.baseUrl`
- `inference.credential.ssoStartUrl`
- `inference.credential.oidc.issuer`, or `.authorizationUrl`, `.tokenUrl` or `.resource`
- `otlp.endpoint`
- `banner.linkUrl`
- `mcp.managedServers["<server name>"].url`
- `group_settings["<group id>"].banner.linkUrl`

A list element is named in brackets by its JSON-quoted name. A managed MCP server called `tickets` therefore appears as `mcp.managedServers["tickets"].url`. Sofia can map the fixed paths to labels with a lookup table, and for the last two she extracts the bracketed text and decodes it as a JSON string.